Of all the workspaces in Claude Models on Google Cloud (Anthropic managed), the Default Workspace is the only one that exists from the start. Setup creates it along with your Anthropic organization. Additional workspaces are created in the Claude Console at **Settings > Workspaces**. That page also lets you rename or archive workspaces, but those two actions aren't available for the Default Workspace.